**Where does Cognition's "3.5x merged PRs" number come from?**

It comes from Cognition's own internal use of Claude Sonnet 3.6. CEO Scott Wu told Anthropic that when Claude Sonnet 3.6 came out in 2024, it produced the biggest leap Cognition had seen in its internal benchmark score. After the company, which makes the AI software engineer Devin, started using the model internally, merged PRs (pull requests) per week rose 3.5x. Wu attributed the increase to there being so many more tasks that could start to be worked on with that model.